**Conversation-history practices for the Rust MCP client**

The conversation-history guidance for the Rust client in the Model Context Protocol (MCP) "Build an MCP client" tutorial has three parts. Assistant blocks are fed back to Claude exactly as they arrived, with thinking blocks and their signatures included. The tool list is passed on every request so Claude can keep calling tools across turns. The number of tool turns per query is capped, which the client does with its `MAX_TOOL_TURNS` constant.